Memory stores in Claude Managed Agents are not eligible for HIPAA. A memory store is the beta feature that gives an agent persistent memory across sessions. The ineligibility isn't specific to memory: it applies to all Managed Agents sub-features. Leaving memory stores out of an application and using other parts of Managed Agents does not change the HIPAA status, which remains "Not eligible."